**Q: The claude-cookbooks Modal deploy gave me a public URL for the research agent. I'm guessing strangers can't just send it prompts without some credential?**

Right. The deploy script in Anthropic's claude-cookbooks repository, `modal_app.py`, prints two lines: a `url:` line with the tunnel URL and a `token:` line. Because the tunnel URL is public, the server requires that token on the messages endpoint, `POST /sessions/{session_id}/messages`, passed as a bearer token in the `Authorization` header. The only open endpoint is `/health`, the liveness check, which answers without a token. Keep both printed values, since a client needs the URL to find the agent and the token to send it prompts.